**`tab_id` in the browser `type`, `wait` and `zoom` inputs**

`tab_id` is an optional field, a string or null, that names the browser tab to act on. In the Claude beta Messages API it is accepted by the inputs of the browser toolset's `type`, `wait` and `zoom` tools: `BetaBrowserTypeInput`, `BetaBrowserWaitInput` and `BetaBrowserZoomInput`. When the field is omitted, it defaults to the active tab.

```
tab_id: optional string or null
```